Gabriel administers the workstations in a university computing lab. Students use Claude Code there, and he would prefer that adding a plugin never means running a shell command chosen by whoever wrote the marketplace entry.

The entries he has in mind use a `command` plugin source. In a Claude Code marketplace's `marketplace.json`, this type names a shell command that prints the absolute path of a plugin directory produced by a locally installed tool. Claude Code runs that command when a user installs or updates the plugin, and again once per session, through `sh` or, on Windows, `cmd.exe`.

Administrators turn command sources off with the `disableCommandPluginSources` setting, which is the control Gabriel needs. Marketplace authors whose users work under that setting have other plugin source types that point to existing files, including `github`, `url`, `git-subdir`, `npm`, and `archive`.